**Supplying AWS credentials from a command that prints them**

If you have a command that writes AWS credentials as its output, Claude Code on Amazon Bedrock can run it and read the result. You won't see the printed credentials, because Claude Code captures them without showing them. Make sure the command works with no TTY, meaning no terminal, since Claude Code provides none on standard input, output, or error. A command of this type belongs in the `awsCredentialExport` setting.